Agents, skills, vault credentials, and memory stores from the hosted Claude Managed Agents service don't carry over to a self-hosted server. That server has its own database, starts empty, and can't import resources or past sessions. Create each resource again on the server, then update the IDs in your client. To look at the recreated resources, use the console on your server, since they don't appear in the Claude Console.